**From warm-up to printed answer in Python**

For a warmed Claude prompt cache entry to be hit, the breakpoint belongs on content that the warm-up and the user request share, not on the `"warmup"` placeholder. Thinking configuration and `output_config.effort` should match as well. Defining the system blocks once keeps the prefix identical, and the answer is read from blocks of type `text`. This Anthropic Python SDK code names the halves `prewarm_cache()` and `respond()`.

```python
client = anthropic.Anthropic()

SYSTEM_PROMPT = [{
    "type": "text",
    "text": "...long system prompt",
    "cache_control": {"type": "ephemeral"},
}]


def prewarm_cache() -> None:
    client.messages.create(
        model="claude-opus-5-6", max_tokens=0, system=SYSTEM_PROMPT,
        messages=[{"role": "user", "content": "warmup"}],
    )


def respond(user_message: str) -> anthropic.types.Message:
    return client.messages.create(
        model="claude-opus-5-6", max_tokens=1024, system=SYSTEM_PROMPT,
        messages=[{"role": "user", "content": user_message}],
    )


prewarm_cache()
response = respond("How do I implement a binary search tree?")
for block in response.content:
    if block.type == "text":
        print(block.text)
```